`{"type": "organization"}` is one of two shapes that the `scope` field takes on an API key in Claude Admin API responses. The field says where the key can work, and this value marks a key scoped to the organization, usable in several workspaces. It includes no workspace ID. The other shape has the type `workspace` and adds the `wrkspc_...` ID of the one workspace that the key is limited to.

```json
{"type": "organization"}
```

```json
{"type": "workspace", "workspace_id": "wrkspc_..."}
```